**Q: Claude installs npm packages fine in my Cowork task. Can it publish my package too?**

A: Not with most settings. In a Cowork task on your computer, `registry.npmjs.org`, `registry.yarnpkg.com` and `crates.io` are download-only. Package installs and `npm audit` work, while publishing, unpublishing and account changes are blocked. Run the publish command in a terminal on your own computer.

The block doesn't apply when **Which sites to allow** is **Any website** (individual plans) or **Domain allowlist** is **All domains** (Team and Enterprise). It also doesn't apply if your organization deploys Claude Desktop with its own model provider. These limits aren't a security boundary, so don't rely on them alone to keep data inside the virtual machine where shell commands run.